**Q: If I pick "Import as my own" for my Claude Desktop zip, what actually shows up? Does Claude still remember things, and will my scheduled tasks start running?**

**Import as my own** is the option for a zip file you exported yourself from Claude Desktop connected to Claude for Government. Choosing it brings your conversations, the files in them, and Claude's memory to the new computer.

Three more kinds of items can come too, but only if your organization allows them: skills you saved, plugins you uploaded, and scheduled tasks. All three arrive turned off, so your scheduled tasks won't be active right after the import, and neither will those skills or plugins.